# Decision Guide: Probe SDK or Another Zoom Skill?

The partner-built Zoom plugin for Claude, published in Anthropic's knowledge-work-plugins repository, includes a `probe-sdk` skill with a routing guardrail. The guardrail tells Claude when the Zoom Probe SDK fits a request and where to send the request when it does not.

**The user needs to know whether a device, network or browser is ready.** Use the Probe SDK. According to the skill, it provides client-side diagnostics and readiness scoring of device, network and browser capability. It is not the tool for meeting or session join.

**The user needs an embedded meeting flow.** Route to the `meeting-sdk` skill.

**The user needs a custom real-time session UX.** Route to the `video-sdk` skill.

**The user needs backend orchestration of events or APIs.** Chain with three skills: `rivet-sdk`, `oauth` and `rest-api`.

Some projects need diagnostics together with one of those other surfaces. For these the skill lists three chains, each pairing the Probe SDK with other skills in the plugin:

| Goal | Chain with |
|---|---|
| Meeting pre-join gate | `meeting-sdk/web/SKILL.md` |
| Video session readiness gate | `video-sdk/web/SKILL.md` |
| Telemetry or report ingestion backend | `rivet-sdk/SKILL.md` and `rest-api/SKILL.md` |

The two backend lists differ by one entry. General orchestration of events and APIs names `oauth` alongside `rivet-sdk` and `rest-api`, while the telemetry and report ingestion chain names only `rivet-sdk` and `rest-api`. The two gate chains point specifically to the web skills under `meeting-sdk` and `video-sdk`.